An invoice-processing app on Claude Fable 5 makes the model call its `record_invoice` tool on every request. After the move to Claude Fable 5.2, those requests return a 400 `invalid_request_error`.

Claude Fable 5.2 rejects forced `tool_choice`, meaning `{type: "any"}` or `{type: "tool", ...}`. The replacement is `{type: "auto"}` plus an explicit instruction naming the tool, with `strict: true` set on the tool so the call matches its schema. If the tool was forced only to get schema-valid JSON, JSON outputs are the alternative.

The instruction normally goes in the `user` turn. When the application requires the call, it goes in a mid-conversation `role: "system"` message after the latest `user` turn, on platforms that support such messages. In organizations with customer-managed encryption keys, strict tool use and JSON outputs aren't available for Claude Fable 5.2, so the app must validate tool input itself.